**Q: What's included in the TinyFish plugin for Claude? Just the list, please.**

The TinyFish plugin in the Claude marketplace includes eight components:

- `doctor`: diagnoses and repairs a TinyFish setup
- `feedback`: files structured feedback about TinyFish
- `tinyfish-authenticated`: automates websites the user is logged into
- `tinyfish-automation`: a goal-driven agent that acts on websites in a live cloud browser
- `tinyfish-browser`: creates a remote stealth Chrome session controlled from code
- `tinyfish-monitor`: watches pages for changes or tracks a topic over time
- `tinyfish-research`: free web search and page reading
- `tinyfish-web`: picks the right TinyFish tool for a web task

Six of the eight names start with `tinyfish-`; `doctor` and `feedback` do not.